**Decision guide: finding and choosing a remote MCP server for Claude**

*Do you want Claude to reach an outside service or tool?*
A remote MCP server may fit. These servers give remote access to a variety of services and tools through the MCP protocol, which broadens what developers and end users can do. Claude API applications connect to them with the MCP connector.

*Where should you look first?*
Anthropic's documentation lists example remote MCP servers. They are third-party services designed to work with the Claude API, which makes the list a reasonable starting point.

*What if none of the examples covers your need?*
The examples are not the whole field. Hundreds more MCP servers can be found on GitHub at https://github.com/modelcontextprotocol/servers.

*Does a place on Anthropic's example list count as a recommendation?*
No. Anthropic does not own the listed servers, does not operate them and does not endorse them. Being designed to work with the Claude API says something about compatibility, and it should not be read as approval.

*How do you make the final choice?*
Apply one test to every candidate, whether it came from the example list or from GitHub: do you trust it? Examine the security practices of the server and go through its terms before any connection. If that review leaves you without trust in the server, do not connect to it, and move on to another candidate.